**I keep my SSH keys and cloud CLI logins in my home folder. Am I right that Anthropic Sandbox Runtime (srt) keeps those away from sandboxed commands when it grants my Windows profile?**

Yes. srt's Windows (alpha) profile read grant treats key and sign-in locations as protected paths, which are never granted and are denied to the sandbox group. In the profile itself these are `.ssh`, `.gnupg`, `.aws`, `.azure`, `.kube`, `.docker`, `.terraform.d`, `.wrangler`, `.vercel`, `.netlify`, `.claude`, `.config\gcloud`, `.config\gh` and `.config\configstore`. The Windows-specific locations of the same tools are covered as well: under `%APPDATA%` these include `gcloud`, `GitHub CLI`, `gnupg`, `com.vercel.cli`, `netlify`, `xdg.config`, `terraform.d` and `terraform.rc`, and there is also `%LOCALAPPDATA%\heroku`.